# Questions from a team lead adopting Claude Code artifacts

*An artifact is a live, interactive page that Claude Code publishes from a session to claude.ai. These questions come up when a team starts using them regularly.*

**I lead the team. Can I change the organization's artifact settings?**
That depends on whether you are an Owner. On Team and Enterprise plans, Owners control artifacts for the organization, and they do it in the claude.ai admin settings at `claude.ai/admin-settings/artifacts`.

**We all type nearly the same request for pull request reviews. Can we shorten it?**
Yes. A prompt you reuse, such as the one below, can become a skill, and you then invoke it in Claude Code as a command.

```text
Make an artifact that walks through this PR with the diff annotated inline.
```

**Can we see who published or shared a given page?**
On Enterprise plans you can. The Compliance API has an Activity Feed that reports who published, shared, or deleted an artifact. The activity types to filter by are listed under `activity_types` in the Activity Feed reference, and the relevant ones have `artifact` in their names.

**Some of our people build artifacts in claude.ai chats and others in Claude Code. Are connector calls configured twice?**
No. Connector calls let a published page fetch data through MCP connectors, and one setting covers both origins. The **Enable artifact connectors** toggle in **Organization settings > Capabilities** applies to artifacts published from Claude Code and equally to artifacts created in claude.ai conversations. An Owner who changes it should expect both groups to be affected.